A platform engineer named Tomasz maintains the shared environment file that configures Claude Code on his company's build machines. It is full of long bare numbers, and a reviewer recently approved a value that was one zero short because nobody could count the digits at a glance.

He can write those numbers more readably. Claude Code 2.1.211 (July 15, 2026) updated its integer environment variables, the ones for timeouts, token budgets and retry counts, to accept two more spellings. Scientific notation works, so `1e6` stands for one million. Digit separators work too, so `64_000` can replace `64000`.

Support for these spellings arrived in 2.1.211, so Tomasz checks every build machine with `claude --version` before he rewrites the file. Once all of them report that version or a later one, he switches the long values over.